**A successful Delete a Credential response**

The Claude API's beta Delete a Credential endpoint, `DELETE /v1/vaults/{vault_id}/credentials/{credential_id}`, returns HTTP 200 when it succeeds. The body is JSON that confirms which credential was removed from the vault, for example:

```json
{
  "id": "vcrd_011CZkZEMt8gZan2iYPQfSkw",
  "type": "vault_credential_deleted",
  "vault_credential_id": "vcrd_011CZkZEMt8gZan2iYPQfSkw"
}
```

The `id` field in that body is deprecated, and `vault_credential_id` is its replacement.